**I've built a task in Claude Cowork that's scheduled to run every Friday against our team's data folder. How should I roll it out?**

Aim the first run at a copy of the data, not the real thing. New workflows in Claude Cowork should be tested on copies first, and a recurring Friday task is a good example of why: scheduled tasks run while you aren't watching.

Duplicate the data into a test folder, point the task there and check what it did. Once you've seen it behave the way you want, switch it to the live folder. The same order applies to any new Cowork workflow, scheduled or not: a copy first, then live files after you've observed the results.